The "Fast Decision Tree" in the Zoom plugin's Meeting SDK Windows runbook maps symptoms to likely causes. Its first entry reads: "401/signature errors -> backend signature claims/time skew/app credentials mismatch." The signature in question is the Meeting SDK signature/JWT that the backend generates, and the app credentials are the Client ID and Secret. The Zoom plugin is a partner-built Claude plugin in Anthropic's `knowledge-work-plugins` repository.